Claude Desktop on 3P reuses the headers printed by an MCP server's helper script (`headersHelper`) for 300 seconds unless told otherwise, and during a session it runs the script again 60 seconds ahead of that expiry. The lead time should exceed how long the script usually takes, so a slow helper needs a bigger value. In the `managedMcpServers` entry, the reuse period is `headersHelperTtlSec` and the lead time is `headersHelperRefreshBufferSec`, both counted in seconds.